An agent that uses a computer tool and moves from Claude Haiku 4.5 to Claude Haiku 5.5 gains the newly available browser use tool, but it will hit an error if its requests still declare `computer_20250124`. Developers on Amazon Bedrock have `computer_20251124` as an additional working option. The general replacement to use with Claude Haiku 5.5 is `computer_toolset_20260801`.